**Falling back to a plain Messages request**

Dropping the `thread` field is a valid response when the Claude Messages API says that a request uses something message threads (beta, header `message-threads-2026-08-12`) don't support. It is the right response if the error names a feature you've never heard of. If the name is familiar, taking that feature out of the request is the alternative. The name, which some responses omit, appears in `error.details.unsupported`, so code checks for the field before reading it. The 400 itself has the `error_code` `thread_unsupported_request`.